An accounting-software startup built a Claude-powered bookkeeping helper for its own staff, and the product manager now wants to sell it. She asks the developer whether the marketing page may say that customers get the same Anthropic safeguards that the company plans to use in-house.

It may not, unless Anthropic agrees first. Enterprise Frontier Safeguards (EFS) is for an organization's internal use only, unless Anthropic approves the company to offer EFS to its customers. An approval obtained from a vendor's link doesn't stretch that far, because it covers internal use alone.

The developer should also pass two details to Legal. EFS is in beta, and it is available under the company's agreement with Anthropic, such as the Internal use only terms, the Commercial Terms of Service, and the Service Specific Terms.